# Worked Example: Trying Opus for One Claude Code Session

A developer's project commits a `.claude/settings.json` containing `"model": "claude-sonnet-5"`. She wants to try `claude-opus-5-5` on one refactoring task without altering any saved configuration.

Claude Code offers three routes for changing a setting: the `/config` menu, an edit to a settings file, and the command line for one session. The first two save the value, so she picks the command line:

```bash
claude --settings '{"model": "claude-opus-5-5"}'
```

This session starts on Opus, and her default is untouched. The flag wins over the committed file because Claude Code applies `--settings` above the user, project, and local settings files. It sits below managed settings, the ones an organization deploys. She could also have given `--settings` a path to a JSON file in place of the inline string.

Two alternatives set the same key for one session. Some keys have their own flag, and `model` has `--model`:

```bash
claude --model claude-opus-5-5
```

A key's paired environment variable also works when it is exported before `claude` runs:

```bash
export ANTHROPIC_MODEL=claude-opus-5-5
claude
```

Had she wanted to experiment with effort, the `--effort` flag covers `effortLevel` and `modelSettings`.

The `--settings` flag has limits that she would meet with other keys. It can't set keys classed as `Managed` or `Global config`, and it can't set some user settings keys, with `prependPlugins` as an example.